Unknown quantities stay unknown when a nonconformance report (NCR) passes into root-cause work. If no count of found parts was recorded, `qty_found` is null and the explanation in `qty_found_reason` is used in place of any invented number. If a containment location has not been verified, its entry is marked `checked: false` and travels onward as unverified, never read as a zero. The consumer bound by both rules is the `root-cause-capa` skill, under the NCR contract of the claude-for-manufacturing plugin in the GitHub repository anthropics/claude-plugins-official.